**Computer use: how does Claude see the screen after acting?**

Through screenshots. Computer use tools, which let Claude click and type in an interface, automatically return a screenshot after each action. Suppose Claude issues a tool call to type some text into a text box in a browser. The result that comes back includes an image of the screen, and Claude can look at what appears in the box. Claude uses these visual snapshots for two purposes: to understand the new state of the environment, and to gauge how far it has progressed toward completing the task. This automatic feedback is one form of environment inspection, the practice of letting Claude observe the results of its own actions.